# Worked example: preparing a Deployment with the Kubernetes Operations example skill

Suppose a Deployment named `api` is headed for production, and the guide is the Kubernetes Operations example skill from the advanced plugin example in Anthropic's plugin-dev plugin. The skill's bundled `examples/basic-deployment.yaml` is a copy-paste starting point, alongside `examples/stateful-set.yaml` and `examples/ingress-config.yaml`.

First come resources, which the skill says always to set for production workloads. Requests are guaranteed resources and limits are the maximum allowed. The sample limits are twice the requests, matching the skill's 2x rule for headroom. The skill also advises starting with low limits, monitoring actual usage, increasing gradually based on metrics and matching requests to typical usage.

```yaml
resources:
  requests:
    memory: "256Mi"
    cpu: "250m"
  limits:
    memory: "512Mi"
    cpu: "500m"
```

Health checks are next. The liveness probe restarts unhealthy pods, and the readiness probe removes unready pods from the service.

```yaml
livenessProbe:
  httpGet:
    path: /health
    port: 8080
  initialDelaySeconds: 30
  periodSeconds: 10

readinessProbe:
  httpGet:
    path: /ready
    port: 8080
  initialDelaySeconds: 5
  periodSeconds: 5
```

A HorizontalPodAutoscaler then scales the Deployment automatically, between 2 and 10 replicas against a CPU utilization target of 70.

```yaml
apiVersion: autoscaling/v2
kind: HorizontalPodAutoscaler
metadata:
  name: api-hpa
spec:
  scaleTargetRef:
    apiVersion: apps/v1
    kind: Deployment
    name: api
  minReplicas: 2
  maxReplicas: 10
  metrics:
    - type: Resource
      resource:
        name: cpu
        target:
          type: Utilization
          averageUtilization: 70
```

Finally, the manifest is validated with the skill's script, addressed through the portable path `${CLAUDE_PLUGIN_ROOT}`:

```bash
bash ${CLAUDE_PLUGIN_ROOT}/skills/kubernetes-ops/scripts/validate-manifest.sh deployment.yaml
```

More depth is available in `references/deployment-patterns.md`, `references/troubleshooting.md` and `references/security.md`.